An API key outside the Default workspace changes one part of the link used to inspect a Claude Managed Agents session. The path segment right after `/workspaces/` should hold that workspace's ID; only keys in the Default workspace use the word `default` there. The end of the path is always the `session.id` value that the TypeScript SDK returned at session creation. For the Default workspace, the complete trace URL reads `https://platform.claude.com/workspaces/default/agents/sessions/${session.id}`.